**What is the Cirra AI Salesforce Admin plugin I saw in the Claude marketplace, and what does it hook into?**

Cirra AI Salesforce Admin is a plugin for Salesforce administration, listed in the Claude marketplace on claude.com. Its listing describes it in one line: "Salesforce admin plugin for use with the Cirra AI MCP Server." That server is the service the plugin is built to work with. Among the items the plugin includes is a connector named Cirra AI, and this connector connects to mcp.cirra.ai. The marketplace page for Cirra AI Salesforce Admin has an "Add to Claude" button, which opens in a new tab.